**Five mistaken beliefs about limits and charges on Claude Platform on AWS**

Claude Platform on AWS is operated by Anthropic and purchased through AWS, a combination that invites some wrong assumptions.

**"We buy CCUs up front and draw them down."** Claude Consumption Units (CCUs) are the unit in which AWS Marketplace denominates usage. They are metered every hour and invoiced monthly, in arrears, on the AWS bill. They aren't prepaid credits, and no balance or commitment exists.

**"Rate limits live in AWS quota tooling."** Anthropic administers them itself, outside AWS quota systems.

**"The Custom tier badge means we negotiated special terms."** The Claude Console's **Rate limits** page displays **Custom tier** for all organizations on the platform. A brand-new organization, which is placed on the Start tier, shows the same badge as one on a higher tier.

**"Tiers only change when we ask."** A request is one route. An organization can also advance automatically as its history of paid AWS Marketplace invoices grows. Each tier is a fixed step pairing rate limits with a monthly spend cap, so a move upward increases both at once.

**"Per-minute limits are the only thing that constrains traffic."** Ramp limits apply too. They bound the speed at which an organization's token usage on a model can increase.